# Design Note: Rolling Out Claude Code on Amazon Bedrock to a Team

**Context.** A platform team will provide the Claude Code CLI and IDE extensions to developers across several AWS accounts under AWS Organizations, and will also run Claude Code in CI. Claude Code supports two setup paths for Amazon Bedrock: a login wizard and manual configuration through environment variables.

**Decision 1: Use manual setup.** The wizard is the path for an individual signing in with their own Amazon Bedrock credentials. Environment variables suit CI and scripted enterprise rollouts, and the manual steps are the ones to follow when deploying across a team.

**Decision 2: Pin model versions first.** A team deployment should have its model versions pinned before the rollout begins, so pinning is a prerequisite on the launch checklist.

**Decision 3: Submit the use case form centrally.** Anthropic models on Amazon Bedrock require use case details before their first invocation. With AWS Organizations, the form can be submitted once from the management account through the `PutUseCaseForModelAccess` API. The identity making the call needs the `bedrock:PutUseCaseForModelAccess` IAM permission. Approval extends to child accounts automatically, so the team makes a single submission.

**Decision 4: Reuse credentials that machines already have.** Claude Code uses the default AWS SDK credential chain. The CI jobs run as Amazon ECS tasks with task credentials, and the shared build hosts have an Amazon EC2 instance profile. Both supply the chain, so the step of configuring AWS credentials is skipped on those machines. Developer laptops have no such source and still need a credential method.